Marketing spend divided by new customers, taken by cohort month, is how the sample ShopCo skill in Anthropic's `data` plugin arrives at Customer Acquisition Cost (CAC). Adding up a customer's Net Merchandise Value (NMV, gross order value minus returns and discounts) since the first order gives Lifetime Value (LTV), a rolling calculation that updates daily. Dividing NMV by order count, with $0 orders left out, gives Average Order Value (AOV). These definitions for the fictional company come from the Business Terminology table in the `data-context-extractor` example skill.